**My team has years of research stored in Benchling. If I hook up the Benchling connector in Claude, I take it the answers come from our own data rather than generic knowledge?**

That's right, according to the connector's listing in the Claude marketplace. With the Benchling connector for Claude, you ask complex questions about your research and get back answers that the listing describes as "structured, traceable" and "drawn from your Benchling data." The listing also claims that these answers come "with the domain depth that general AI tools can't match," which is the listing's own comparison. For your team to use the connector, AI Chat has to be enabled in the Benchling account.